**Deleting everything Claude Code stored about a project**

A project used with Claude Code builds up transcripts, tasks, file history and a config entry. To remove all four kinds of state with one command, the May 1, 2026 release (Claude Code 2.1.126) introduced a subcommand whose argument is `[path]`. Its options at release were `--all`, `-i/--interactive`, `-y/--yes` and `--dry-run`. The subcommand is `claude project purge`:

```
claude project purge --interactive
```